**When Microsoft Entra ID refuses the `resource` value**

Microsoft Entra ID accepts an OAuth `resource` parameter only if it is an Application ID URI of the API whose scopes the request asks for. Claude Desktop fills that parameter with the URL a managed MCP server publishes about itself, which may not qualify. An administrator has two ways out: switch **Omit resource parameter** to **On**, or add the published URL as an Application ID URI in Microsoft Entra ID. The mismatch shows up in the browser or in `main.log` as error `AADSTS9010010`.